Either `claude-sonnet-5` or `claude-sonnet-5-5` may be listed as an explicit refusal fallback when the request goes to `claude-sonnet-5-6`, and no third model is permitted. An Opus ID such as `claude-opus-4-8` is therefore not a valid entry for it. The restriction concerns the array form of the `Fallbacks` property on a beta messages call in the Anthropic C# SDK, a server-side feature whose documented platforms are Claude Models on Google Cloud (Anthropic managed) and the Claude API.

```csharp
Model = "claude-sonnet-5-6",
Betas = ["server-side-fallback-2026-07-01"],
Fallbacks = new([new("claude-sonnet-5")]),
```